# From a copied folder to a published Claude Code plugin

A Claude Code plugin can be in daily use without ever being published. A person who receives the plugin directory may move it, along with its `.claude-plugin/plugin.json`, under `~/.claude/skills/`, and Claude Code will load it at startup in every session, provided an administrator hasn't blocked skills-directory plugins. What that person has is a copy.

Publishing adds installation by name and a way to receive updates. To publish is to list the plugin in a marketplace, which is a JSON catalog recording plugins and the location to fetch each from. Authors have two options: a marketplace of their own, or Anthropic's directory.

An author's own marketplace is a `.claude-plugin/marketplace.json` file on a git repository or other host. A file for one plugin at the repository root looks like this:

```json
{
  "name": "your-marketplace",
  "owner": { "name": "Your Name" },
  "plugins": [
    { "name": "deploy-helper", "source": "./" }
  ]
}
```

Access to the repository determines the audience, so a private repository that a team can clone serves that team. Automatic updates are off on this route, and users update by running a command.

Anthropic's directory has two prerequisites: the plugin must be held in a GitHub repository, and the author must submit from a paid claude.ai plan. Its audience adds the plugin on claude.ai or in Cowork, and through account sync the plugin appears in their Claude Code sessions too. These users are updated automatically, after the version the author pushes is published.